The tunnel client, part of the tunnel stack that you install for an MCP tunnel in Claude Enterprise, reads its connect token at startup. That token then determines how long the client stays connected. Soon after the token expires, the tunnel client disconnects. Revocation has the same effect: an install of the stack disconnects when its token is revoked. For this reason, each install moves to a new token before an Owner revokes the old one.